"We can always copy the command from the dialog again," reads a comment in the handover notes of an escape-room booking app. Its author ran Terraform from a downloads folder to create a Google Cloud Storage bucket for customer-owned storage, part of Enterprise Frontier Safeguards (beta) on Claude Platform, and saved nothing.

The comment holds only until setup succeeds. The Claude Console shows the `terraform apply` command, filled in with the team's values, during setup. It stops showing that command once **Test setup** passes in the Claude Console, or once the bucket is activated through the Admin API.

Before either happens, the author should store the full apply command with its five `-var` values (`project_id`, `project_number`, `organization_id`, `bucket_name` and `region`). The entire folder containing `customer-bucket-setup-gcs.tf` needs keeping too, not just that one file.